**AI Fluency for Scientists (beta)**

AI Fluency for Scientists is a Claude Academy course, currently in beta, that teaches a structured way to approach scientific work in an AI-fluent manner. It contains 40 lessons and takes about 3 hours in total. Individual lessons run from 2 to 7 minutes, and most of them are hands-on exercises carried out in Claude. The course does not award a completion badge.